**Our codebase is huge. I heard the Clangd LSP plugin for Claude Code does background indexing to help with that. Is that true, and what else is on its feature list?**

That's right. Background indexing for improved performance on large codebases is one of four key features in the Clangd LSP marketplace listing. The other three are code intelligence with IntelliSense and symbol navigation, real-time diagnostics and linting, and automatic code formatting. The plugin provides these by integrating clangd, the official LLVM/Clang language server, into Claude Code for C and C++ work. For a large project, the indexing is the feature that the listing ties to performance, while the rest concern finding symbols, spotting problems and keeping code formatted.